An empty `allowed_hosts` list leaves the web tools with nothing to return in a Claude Managed Agents (beta) environment that uses `limited` networking. No `web_fetch` call yields a page, and no `web_search` call yields a result. Setting `allow_package_managers` or `allow_mcp_servers` to `true` does not change this, because neither flag contributes hosts for the two tools. The Python configuration fragment below is one such case.

```python
"networking": {"type": "limited", "allow_package_managers": True}
```